# The Download artifact content endpoint in the Claude API's Compliance API

Among the routes that the Claude API groups under `/v1/compliance/`, one is dedicated to retrieving what an artifact version contains. Its name is Download artifact content, and its stated purpose is to download the content of an artifact version for compliance purposes.

The route is an HTTP GET request:

```
GET /v1/compliance/apps/artifacts/{artifact_version_id}/content
```

Reading the path from left to right shows how the request is addressed. The prefix `/v1/compliance/apps/artifacts/` places the call among the Compliance API's artifact routes. The segment in braces is a placeholder that the caller fills in. The fixed suffix `/content` closes the path.

That placeholder is the endpoint's one and only path parameter. A path parameter is a value written into the URL itself, and here it is called `artifact_version_id` and has the type string. The name carries the main idea of the endpoint: the unit being downloaded is a version. A caller names one specific artifact version in each request, and that ID determines which content comes back.

The response is the full text content of the artifact version that the URL names. A program that needs the text of three artifact versions therefore sends three GET requests to this endpoint, each with a different `artifact_version_id` in the path, and receives the complete text of the matching version from each one.